# Worked example: an audit trail across an off period

Consider a standalone Claude Console organization (no parent organization) without Enterprise Frontier Safeguards. In this kind of organization an admin is allowed to turn off the **Compliance API** toggle. The Activity Feed is the Compliance API's log of who did what and when, and this example follows what it holds over one week.

- **Monday:** the Compliance API is on and activity is recorded.
- **Tuesday morning:** an organization admin switches the toggle off in Claude Console.
- **Tuesday to Thursday:** members of the organization keep working.
- **Friday morning:** an admin switches the toggle on again.

On Friday afternoon a developer queries the Activity Feed and asks four questions.

*Are Monday's events still there?* They are. Disabling the Compliance API deletes nothing that was already recorded.

*Can Wednesday's ordinary activity be retrieved?* It cannot. Whatever went unrecorded while the API was off is unrecoverable, and re-enabling does not bring it back.

*Does the feed explain the gap?* It does. Both the Tuesday and the Friday change appear as `org_compliance_api_settings_updated` activities, each showing who changed the setting and when. The disable is logged even though other activity stops being recorded. Access Transparency events are likewise an exception and are recorded during the off period.

*Is Friday afternoon covered?* Yes, because recording resumed when the API was turned back on.

One more detail concerns keys. Had an admin created a Console Admin API key on Wednesday, it would lack `read:compliance_activities`, because that scope is granted only to keys created while the Compliance API is enabled for the organization.